**Predict the outcome: four fragments of Claude API code in TypeScript**

Each fragment comes from an ES module (ESM) `.ts` file that uses the Claude API TypeScript SDK. Decide what happens before reading on.

**A.**
```typescript
const file = path.join(__dirname, "sample.png");
```
*Outcome:* the script throws `ReferenceError: __dirname is not defined` when the line runs. ES modules define neither `__dirname` nor `__filename`, so this pattern should never be written in such a file.

**B.** The script lives in `tools/` and is launched from the folder above it.
```typescript
const data = fs.readFileSync("./sample.png");
```
*Outcome:* the file is sought in the launch folder, since a bare relative path follows the current working directory. To reach an image stored next to the script, compute `const here = path.dirname(fileURLToPath(import.meta.url))` and build the path from `here`.

**C.** `response` is the awaited result of `client.messages.create`.
```typescript
console.log(response.content[0].text);
```
*Outcome:* a TypeScript error. The array is `ContentBlock[]`, a discriminated union, and the first element has not been shown to be text. The working version checks the tag:
```typescript
for (const block of response.content) {
  if (block.type === "text") console.log(block.text);
}
```

**D.** The model supports mid-conversation system messages, which are operator instructions placed inside `messages`.
```typescript
messages: [
  { role: "user", content: "Hello" },
  { role: "assistant", content: "Hi, how can I help?" },
  { role: "system", content: "Answer in French from now on." },
],
```
*Outcome:* the placement is invalid. Being the final entry satisfies one requirement (last, or followed by an `assistant` turn), but the preceding message is a plain `assistant` reply. Only a user message, or an `assistant` message that ends in server-tool use, may stand directly before the system entry.